**Q: Our prototype records the browser mic in short pieces and sends each one to Zoom Scribe. Before we build further on it, what are the known drawbacks?**

The `scribe` skill in the partner-built Zoom plugin for Claude calls this approach browser microphone pseudo-streaming and warns that it adds four costs: repeated upload overhead, chunk-boundary drift, browser codec/container variability and transcript stitching complexity.

The skill describes the pattern as a fallback demo rather than the preferred production architecture. Zoom AI Services Scribe exposes no documented real-time streaming API surface, so for actual live stream ingestion, low-latency continuous media or server-push media transport, the skill routes to the plugin's `rtms` skill instead.